"Dim the lobby lights to 40 percent," types a theater's stage manager. The developer behind the building-control app currently asks Claude for a sentence and then hunts through it with regular expressions for a room name and a number.

Tool use with Claude replaces that guesswork. The developer defines a JSON schema for each external tool or function, such as one that sets a light level. The model relies on those schemas to decide when a tool applies and how to use it. When a call is appropriate, it can output instructions for that call, with parameters, instead of plain text.

Since the lighting code expects a fixed shape, the feature's "strict" mode suits it: strict mode makes the model's JSON output follow the JSON schema supplied in the input parameters. In the Anthropic Java SDK, a schema can also be derived from a top-level or `static` nested class.